`provider "anthropic"` accepts an `organization_id` that pins a configuration for the Anthropic Terraform provider (beta) to one organization. Every plan checks that the credentials belong to it and refuses to proceed when they don't.

```hcl
variable "organization_id" {
  type = string
}

provider "anthropic" {
  organization_id = var.organization_id
}
```

The ID has the shape of a UUID and is listed on the Organization settings page of the Claude Console. Export it with your own value in place of the zeros:

```bash
export TF_VAR_organization_id="00000000-0000-0000-0000-000000000000"
```